**Q: What kind of answer should I expect from the TRES report advisor skill? A long rundown of every option?**

A short one. The `tres-report-advisor` skill in the TRES Finance plugin for Claude Code instructs Claude to keep answers to 3-6 sentences. Claude is told to infer the user's goal and to ask one clarifying question only when the intent is genuinely ambiguous. It then recommends one primary report and names the Excel tabs and columns to focus on. Alternatives appear only when they add real value. The answer should include the report's API type, an identifier such as `EXTENDED_RAW_TRANSACTIONS` that allows programmatic generation, plus any filters or date parameters that matter. For the complete catalog of the 18 TRES reports, the skill points to `references/report-catalog.md`.